A backend developer at a travel startup runs an asynchronous service that fetches raw responses from Claude and then parses them. He is about to upgrade Anthropic's Python library and wants to know whether that parsing line needs editing.

On the async client of Anthropic's Python SDK 1.0, results obtained through `with_raw_response` need their parse call awaited. The async client is the version of the SDK used with Python's `async` and `await` syntax. The parsing step is written as:

```python
await response.parse()
```

Here `response` is the result returned through `with_raw_response`. He should look for each place where the service uses `with_raw_response` on the async client and make sure `parse()` is awaited. Python SDK 1.0 is a breaking release, and Anthropic's migration guide has before-and-after snippets for this change and every other.